The stat cards on the slide made by the S&P Global funding-digest skill are four large-number callouts in the top row of the funding recap. They show Total Raised, # Rounds, Avg Pre-Money Valuation and Largest Round. One of the four is conditional: if pre-money valuations are mostly undisclosed for the period's deals, the skill substitutes a different metric, and it gives Median Round Size and # New Unicorns as examples.